What credential should an MCP gateway present to the tools behind it when a call arrives from self-hosted Claude Managed Agents? It should present its own, for each tool that it calls. The JWT that came with the agent's request lets any holder act as that agent at its audience until expiry, and the gateway should never hand it onward. That JWT, which the Managed Agents server signs to name the agent, is the agent identity token.